Midway through a billing month, a freight brokerage buys another Premium seat on its Claude Team plan. The developer who runs its quote-drafting service on the Claude API checks the linked Claude Console organization, finds no extra money, and suspects a billing error.

Nothing is wrong. A Team plan's included API credits are calculated from the seats on the plan at the start of each billing month, and that rule covers the first credit too. The brokerage began the month with three Standard seats ($20 USD each) and two Premium seats ($100 USD each), so it received $260 USD. The new Premium seat counts next month, when the credit becomes $360 USD.

All seats feed a single pooled monthly balance, which is capped at $500 USD. Two further Premium seats would add up to $560 USD on paper, but the brokerage would receive $500 USD.